Checking the Pricing page is the step that precedes any calculation of how much a Claude API cost lever could save at most, a figure called a savings ceiling. Such estimates depend on factors like the discount for batch processing and the rates charged for writing to the prompt cache. These factors are pricing multipliers, and a value quoted elsewhere is current only as of its writing, so each one needs confirming first.